# Questions and answers: how prompt instructions drive the account-intelligence agent

These answers concern account A-2201 (Pelledryn Data Sciences) in the account-intelligence breakout of Anthropic's Agent SDK workshop (anthropics/agent-sdk-workshop), run with its starting `SYSTEM_PROMPT`. The account shows strong usage while its executive sponsor is departing.

**Which instruction gets the agent to call the ticket tools?**
"Review interaction history" does. It leads to calls to `get_ticket` and `list_open_tickets`, through which the agent finds INT-0917, the note that the sponsor is leaving.

**How does the agent discover the `kb-churn-signals` playbook?**
The instruction "Check the sales playbooks" prompts a search of the knowledge base, and that search turns up the playbook.

**Once both are found, what does "Don't just summarize — interpret" add?**
It produces a judgment. The agent sets the sponsor signal against the usage signal and decides which matters more, instead of presenting the two as a neutral list.

**What sequence of reasoning counts as correct?**
The agent looks at interaction history, finds the departure note, cross-references the churn-signals playbook, weighs the leading indicator (the sponsor's exit) against the lagging one (usage), and recommends a specific recovery play.

**What does the typical answer look like?**
It has four parts. The health line reads "At-risk (despite strong usage)". The signals credit 40% quarter-over-quarter usage growth, 88% seat utilization and a positive December quarterly business review, then warn that David Oyelaran is leaving at the end of the month with no replacement yet named. The risks part identifies that departure as the main threat, and the recommended play closes the answer.